**`quality=92` and `subsampling=0` in the Claude Cookbook zoom tool**

`subsampling=0` is the Pillow save option that the Claude Cookbook's Python zoom tool uses to keep full chroma (color) resolution in its JPEG crops, alongside `quality=92`. The alternative, 4:2:0 subsampling, halves color detail and can smear colored chart lines that are 1-2 px wide once a crop is magnified. Both options are passed only when the output format is JPEG, inside the encoding helper `pil_to_base64()`.

```python
buffer = BytesIO()
image.save(
    buffer, format=format, **({"quality": 92, "subsampling": 0} if format == "JPEG" else {})
)
return base64.standard_b64encode(buffer.getvalue()).decode("utf-8")
```